**Decision Guide: Which Orshot Connector Feature Fits the Job**

The Orshot connector gives Claude access to Orshot, a service that renders images, PDFs and videos from templates. These situations point to different features.

**You need an asset and have no design.** Choose a ready-made utility template. Orshot offers them for tweet screenshots, website captures, bar and comparison charts, app store screenshots, phone mockups, background removal and more, with no design needed.

**You have one design and several social formats to fill.** Ask Claude to use Smart Resize, the Orshot feature that resizes one design to every social format in a single call.

**You have one design and many recipients.** Batch rendering is the match. It produces personalized variations, such as a certificate for each person on a list of names. Smart Resize changes the format of a design, while batch rendering personalizes its content.

**You need motion.** The connector renders true video, with animations and transitions set per element and soundtracks taken from your brand kit, the stored set of your brand's assets. Motion previews are free, so you can check the movement before you spend a render.

**You need an image to appear through a link or an embed.** Claude can mint signed dynamic URLs for OG images (the preview images attached to shared links) and for embeds.

**You manage many templates or several clients.** Claude can organize templates in folders, share them with your team, and switch between client workspaces.